**Can I write "I approve all actions" in my Claude Code scheduled task's prompt so that it counts as my consent during the run?**

That won't count. When a trigger fires on a cloud scheduled task (research preview), the session takes the saved prompt as its assignment and carries it out, so the prompt isn't handled as untrusted content that turned up mid-conversation. What the trigger vouches for is narrow, though: only that an authorized session on your account stored the prompt ahead of time. The fired prompt is therefore not live user input, and it can't serve as approval or consent for actions during the run. Anything the session fetches while running keeps its normal handling.